**Where should downloads land when I run a driver for the Anthropic Python SDK's browser toolset? One shared folder for uploads and downloads?**

Keep them apart. Point the driver for `browser_toolset_20260801` at one dedicated download directory that is outside every upload root (the directories from which `file_upload` may read) and out of reach of the model's other tools. For example, use `/task/uploads` as the upload root and `/task/downloads` for downloads.

Nothing the model can reach should write to an upload root, and downloaded files are untrusted page content: never execute them, store them as trusted or forward them unchecked. Set the location in the driver itself, because the `download_dir` parameter of `BetaLocalFilePolicy` does not move downloads.